**Where to declare an MCP App's sandbox origin**

The origin that an MCP App's interactive UI is served from in Claude is declared by the MCP server. Look at the content item that your `resources/read` handler returns, and find the resource's `_meta.ui` metadata there. The sandbox origin goes alongside those other values, in the `domain` field, whose full name is `Resource._meta.ui.domain`. Use the format that the target host defines. If Claude shows an error instead of the app after you set it, consult Troubleshoot MCP Apps.